Turning a recorded patient visit into a clinical note ready for signature is the task shown in an illustrative example from Anthropic, where the note is marked as generated in 47 seconds from a 12-minute recording. It draws on the ICD-10 and NPI Registry connectors and flags one medication item and one billing item for review before signing. Anthropic's healthcare page calls this ambient scribing, and says health startups can build scribing, chart review, and clinical decision support products with Claude's Developer Platform.